Lukas, a geneticist, has three reservations about using AI. He has a dataset he isn't comfortable handing over, he distrusts answers that arrive with no working shown, and he doesn't know how he would judge a long task done without him watching.

The learning goals of AI Fluency for Scientists, a beta course on Claude Academy, match those concerns one for one. By the end, a learner can get help analyzing sensitive data without sharing the data itself. They can ask for answers they are able to check, with the code, assumptions and sources shown. They can also hand off an entire workflow and test whether the result deserves trust. Lukas would practice these skills mostly through hands-on exercises in Claude, in lessons of 2 to 7 minutes.